**`client.messages.count_tokens`**

`client.messages.count_tokens` is the Anthropic Python SDK method that counts the input tokens of a list of messages for a given Claude model. It takes `model` and `messages`, and it optionally takes `tools` so that tool definitions are included. The number is read from the `input_tokens` attribute of the object it returns.

```python
response = client.messages.count_tokens(
    model="claude-sonnet-5-5",
    messages=messages,
    tools=tools,
)
print(response.input_tokens)
```